`ANTHROPIC_BASE_URL` set to a custom value means Claude Code connects through an LLM gateway or proxy. In that configuration, a Claude Enterprise organization's customer-managed encryption key (CMEK) does not apply to Claude Code's operational telemetry. To turn the telemetry off, set the `DISABLE_TELEMETRY` environment variable to `1`:

```bash
export DISABLE_TELEMETRY=1
```